Once a Claude Managed Agent and an environment exist, a run needs three values from them: `agent.id`, `agent.version` and `environment.id`. The first two identify the agent together, inside a dict of type `"agent"`, while the environment is identified by its id alone. The Claude Cookbook's MongoDB Atlas recipe adds the title "Fraud review" and hands everything to `client.beta.sessions.create`, the beta Python SDK method that creates the session:

```python
agent_ref = {"type": "agent", "id": agent.id, "version": agent.version}
session = client.beta.sessions.create(
    agent=agent_ref, environment_id=environment.id, title="Fraud review"
)
```